# Claude Platform on AWS with a profile on the SSH host

Claude Platform on AWS supports the same host-profile setup that Claude Desktop SSH remote sessions use for Amazon Bedrock, starting with Claude Desktop 20.12914.0. The steps for placing an AWS profile on a Linux or macOS SSH host carry over, except that the profile gets the permissions of Claude Platform on AWS in place of those for Amazon Bedrock. With in-app AWS sign-in (IAM Identity Center) on either provider, users sign in on the host instead.